`AnthropicFoundry` is the client class that the Anthropic Python SDK provides for using Claude through Microsoft Foundry. Its setup is shorter than that of the SDK's other five platform clients, since it has no extra dependencies. The clients for Amazon Bedrock, Claude Platform on AWS and the two Google Cloud offerings each call for a pip extra, while Foundry support is included in the base `anthropic` package.

```bash
pip install anthropic
```

```python
from anthropic import AnthropicFoundry
```